**Questions and Answers: Claude on Amazon Bedrock**

*What is Claude on Amazon Bedrock?*
It is one of the Claude API options that Anthropic offers on Amazon Web Services (AWS). The Claude models are fully managed by AWS, and Anthropic says customers can build with unified governance and international data locality.

*What does "unified governance" mean here?*
Anthropic uses the phrase to mean that customers apply their own policies, logging, and access controls.

*How do developers call Claude on Bedrock?*
They use the Bedrock SDK (software development kit), which lets them integrate Claude into their team's AWS workflows.

*Why would a company doing legal work choose it?*
Jeff Reihl, an Executive VP and CTO quoted on Anthropic's Claude on AWS page, gave his reasons: "Legal use cases also require high-quality technical analysis, long context windows for processing detailed documents, and fast outputs. That's why we've chosen Claude on Amazon Bedrock as an important part of our AI strategy." A context window is the amount of text a model can take in at one time.

*Has any customer reported a measured result?*
Chris Whyde, a Senior VP of Engineering and Data Science, is quoted in the Bedrock part of the same page. He said that by extracting geospatial data from his company's content libraries, Claude rapidly builds personalized travel itineraries that would otherwise take his team days to craft manually. He reported that this had already reduced production costs by 80% in tested markets.